**Q: What are the "canvas" and "action" classes in Zoom's Video SDK for Linux?**

"Canvas & Actions" is a small category of three classes in the Zoom Video SDK Linux API reference, which the Zoom plugin for Claude carries in its video-sdk skill. `IZoomVideoSDKCanvas` is the canvas for video and share, so a single class covers both. `IZoomVideoSDKShareAction` represents a share action. `IMonitorListBuilder` is the monitor list builder, and it is the one class in the category without the `IZoomVideoSDK` prefix.